type-design-analyzer, code-reviewer and code-simplifier are review agents bundled in the PR Review Toolkit plugin. type-design-analyzer analyzes type encapsulation, reviews invariant expression and rates type design quality. code-reviewer checks CLAUDE.md compliance, detects bugs and issues, and reviews general code quality. code-simplifier simplifies complex code, improves clarity and readability, and applies project standards while preserving functionality.